**Why the Postgres session-store tests get skipped**

Skipped conformance tests in `examples/session-stores/postgres` of the Claude Agent SDK for TypeScript mean that no database address was supplied. Since nothing like `ioredis-mock` exists in-process for Postgres, the tests for the reference `PostgresSessionStore` need a live server. One can be started with `docker run -d -p 5432:5432 -e POSTGRES_PASSWORD=postgres postgres:16-alpine`. The tests work in a random-suffixed table that is dropped at teardown. They execute once `SESSION_STORE_POSTGRES_URL` is set:

```bash
SESSION_STORE_POSTGRES_URL=postgresql://postgres:postgres@localhost:5432/postgres \
  npm run test:live
```